**How to extract cited fields with the Claude Messages API**

Structured outputs cannot be used in a request that enables citations, the feature that links Claude's claims to document passages. You can still obtain a record in which each value has its own evidence by requesting lines of text and parsing them yourself.

**1. Ask for one line per field.** Send a `document` block with `"citations": {"enabled": true}`, then a `text` block with a prompt such as:

```text
Extract these fields from the document: grass_color, sky_color.
Answer with one line per field in the form "field: value", and cite the document for each line. After the colon, write only the value, with no explanation or quotation.
```

**2. Rebuild the lines.** Go through the response's `text` blocks in order. Add each block's text to the line you are building, and begin a fresh line whenever a newline character appears.

**3. Carry the citations along.** A block's `citations` belong to every line that includes some of that block's text. Handle both layouts: the cited block may contain just the value, or it may contain the full line.

**4. Split names from values.** Ignore any line without a colon. Cut the others at the first colon, and trim spaces from both halves.

**5. Filter.** Discard a line if its name is not one of the fields you requested. A closing note is a typical example.

**6. Validate.** Confirm that `grass_color` and `sky_color` each ended up with a value and one or more citations. The API promises neither, so this check belongs in your code.